**Which knobs change model, effort and progress output in the Claude Cookbook multi-agent latency recipe?**

"Multi-agent teams under latency pressure and budgets" reads three environment variables in Python:

```python
MODEL = os.environ.get("COOKBOOK_MODEL", "claude-fable-5-1")
EFFORT = os.environ.get("COOKBOOK_EFFORT", "xhigh")
USER_ID = os.environ.get("COOKBOOK_USER_ID")
PROGRESS_EVERY = 30
```

`COOKBOOK_MODEL` sets the model for every agent and defaults to `claude-fable-5-1`. The approach has not been fully tested on Claude Opus 5 and earlier models. `COOKBOOK_EFFORT` defaults to `xhigh` and accepts `low`, `medium`, `high`, `xhigh` or `max`. `COOKBOOK_USER_ID` is optional and is sent as `metadata.user_id` when set.

Progress output is controlled by a constant rather than an environment variable. `PROGRESS_EVERY` is the number of seconds between the progress lines a run prints, and `None` prints none.